# How to keep a command menu current with the TypeScript Agent SDK

An application built on the TypeScript Agent SDK that offers a menu of commands has to handle a list that changes while the session runs.

**1. Listen for changes.** Claude Code emits `SDKCommandsChangedMessage`, with `type: "system"` and `subtype: "commands_changed"`, when the available commands change mid-session. One example is skill discovery as the agent enters a subdirectory.

**2. Overwrite the cached list.** The `commands` field, typed `SlashCommand[]`, holds the complete updated list. Replace what you had stored.

```typescript
import { query } from "@anthropic-ai/claude-agent-sdk";

let menu: unknown[] = [];

for await (const message of query({ prompt: "Review the packages folder" })) {
  if (message.type === "system" && message.subtype === "commands_changed") {
    menu = message.commands;
  }
}
```

**3. Expect MCP prompts to change the list too.** On Claude Code v2.1.281 or later, the same message is sent when prompts from an MCP server are added to or removed from the list. A server that finishes connecting after the session has started is a typical cause.

**4. Check the SDK version before relying on `supportedCommands()`.** From Agent SDK v0.3.216, this method tracks the most recent push, so calling it after a `commands_changed` message returns the same updated list. Earlier SDK versions return the snapshot taken at initialization and never show mid-session changes.

**5. Read command output from the assistant message.** When the user picks a command such as `/context` or `/usage` and you send it as a prompt, the output arrives as an `SDKAssistantMessage`. The SDK defines a type named `SDKLocalCommandOutputMessage` (`subtype: "local_command_output"`), but Claude Code doesn't emit it, so a handler for it never runs.